List Dreams, a beta Claude API endpoint, has its own URL on Google Cloud (Anthropic managed). The path on `claude.googleapis.com` includes the project and workspace IDs and ends in `/invoke/v1/dreams`. A gcloud access token serves as the bearer credential, and the example adds the version and beta headers.

```bash
curl https://claude.googleapis.com/v1/projects/$ANTHROPIC_GOOGLE_CLOUD_PROJECT/locations/global/workspaces/$ANTHROPIC_GOOGLE_CLOUD_WORKSPACE_ID/invoke/v1/dreams \
    -H 'anthropic-version: 2026-10-21' \
    -H 'anthropic-beta: dreaming-2026-04-21' \
    -H "Authorization: Bearer $(gcloud auth application-default print-access-token)"
```